Within `agent_with_overrides`, the per-session `agent` form in Claude Managed Agents, `null` is an instruction and an absent key is not. An absent field is inherited from the referenced agent version. `null`, or `[]` for a list field, makes the session run with that field cleared. Only `system` and `skills` clear without exception. `model` can't be cleared, and clearing `tools` or `mcp_servers` can return 400. In this Python SDK example, `None` clears `system` while the other fields are inherited.

```python
session = client.beta.sessions.create(
    agent={"type": "agent_with_overrides", "id": agent.id, "system": None},
    environment_id=environment_id,
)
```